# The life of a refresh token in a Claude sign-in

A refresh token lets an app obtain new tokens later, and an app receives one when a sign-in with Claude includes the `offline_access` scope. Signing in with Claude is a Beta Service and has refresh rules of its own. They replace the rules in OAuth endpoints and parameters and in Refresh the OAuth tokens, which cover billing connections only.

It helps to think of each stored token as being in one of four states.

**Current.** The app holds the most recent `refresh_token` and can send it. It should have only one refresh in flight.

**Replaced.** A refresh response arrived with a new `refresh_token`. The previous token is dead immediately, because no grace period applies. Presenting it again is worse than useless: it might end the newest tokens as well.

**Uncertain.** The app sent the token and got a 429, a 5xx, or no response at all. Since no replacement was received, the app retries with the same `refresh_token`, after waiting at least as long as any `retry-after` header says. Should the earlier request have completed on the server, the retry fails with `invalid_grant`, and the person must sign in again.

**Superseded.** The person signed in again, and both the earlier and the later sign-in had `offline_access` and only sign-in scopes (`openid`, `email`, `profile`, `offline_access`). The new sign-in can then end the earlier tokens, even if they live on another device. The earlier refresh token stops working at the code exchange, and the earlier access token follows within a few minutes.

The difference between the second and third states decides whether resending is safe: it is the prescribed step when no replacement arrived, and a risk once one has.